An instructor preparing a workshop on infrastructure as code wants a short demo. He plans to read his organization's event delivery addresses from Anthropic, but he only wants a handful on screen rather than every one.

The optional `max_items` argument does this. In the `anthropic_beta_organization_webhooks` data source of the Anthropic Terraform provider (public beta), `max_items` is a Number giving the maximum number of items to fetch. Each item is one webhook endpoint.

```hcl
data "anthropic_beta_organization_webhooks" "demo" {
  max_items = 3
}
```

Zero does not mean "fetch nothing." When `max_items` is unset or set to 0, all items are fetched. A student who writes `max_items = 0` expecting an empty list gets the complete set of endpoints in `items`, the same result as leaving the argument out.